Allowlisting has to be finished before an agent that uses a Model Context Protocol (MCP) server is saved in self-hosted Claude Managed Agents. Finished means that the server's exact hostname is in `mcp.allowed_hostnames` in the settings file, that the entry includes a port if the host also runs other services, and that the change has been applied. Skip this work and the save is rejected with status `400` and the message `MCP server URL host "{host}" is not allowed`.